When Quantium searched for an enterprise AI platform, it needed a partner that could match work ranging from strategic consulting to advanced analytics and software development, while meeting strict requirements for security and ethics. According to Anthropic's case study, one option distinguished itself through its handling of complex analytical problems, its reasoning on technical challenges, its data privacy protections, its commitment to responsible AI development and its versatility across business and technical work. Quantium chose that option, Claude Enterprise.